**Create a Credential across the Claude API, AWS and Google Cloud**

Create a Credential, the Managed Agents beta call that stores a credential in a vault, has curl examples for the Claude API, Claude Platform on AWS and Google Cloud (Anthropic managed). All three send an identical JSON body and these headers:

```bash
-H 'Content-Type: application/json' \
-H 'anthropic-version: 2026-10-21' \
-H 'anthropic-beta: managed-agents-2026-04-01'
```

The differences are limited to the URL, the authentication (an Anthropic API key, AWS SigV4 signing, or a Google access token) and the workspace, which AWS takes in the `anthropic-workspace-id` header and Google Cloud takes in the URL path.